**I switched to adaptive thinking and got 200s everywhere. Am I done?**

*Java app, previously Claude Sonnet 5.5 with thinking off, now Claude Sonnet 5.6. Every request succeeds.*

Not yet. Code that ran with thinking off can break on Claude Sonnet 5.6 without any API error, so review how it reads responses. Three things differ:

- A response can begin with `thinking` blocks, so the first content block may not be the answer text.
- Thinking counts toward the output limit, `max_tokens`. In your Java SDK (and in PHP) that's `maxTokens`; C# and Go call it `MaxTokens`.
- The progress updates that the model writes between tool calls come back empty by default.

Anything that grabs the first block, relies on a tight token limit, or displays those updates needs updating.